**Q: I'm a project manager, not an engineer. I thought Claude Tag was purely a coding bot. Is there anything in it for me?**

Plenty. Claude Tag (Claude in Slack, on Team and Enterprise plans) has several common uses that involve no code. It tracks projects and chases approvals, posting standing status digests and following up until an approval lands. Once a discussion is settled, it can convert the thread into a decision doc, a customer reply, or filed tickets. You can also work with it from a channel of your own, for scratch questions, digests of channels you don't follow, and follow-ups on things you said you'd do.